# FAQ: what arrives right away and what waits for the turn to end

These answers apply to Claude Managed Agents (beta, header `managed-agents-2026-04-01`) in sessions with async tools, where the agent's scripts can have tool calls open.

**A subagent made a call that needs my answer. When do I see it?**
Immediately. A subagent's call that waits on you reaches the primary thread's stream without delay.

**Where does the result of that call show up?**
A result that the server writes for the call appears on the subagent's stream.

**Why hasn't the primary thread received the subagent's final reply?**
The final reply waits until the subagent's turn ends. Before that, the subagent is able to send a message to the primary thread.

**Why is there an extra model request on a subagent's thread?**
One possible cause is a reminder. A subagent can read a script's output and then wait without replying to the primary thread. The server can remind it to reply, once, and the reminder adds a model request.

**When does an outcome evaluation start?**
It waits until the turn ends.

**Can I send `user.define_outcome` in the middle of a turn?**
The answer depends on the session's state:

| State when you send the event | What happens |
| --- | --- |
| `running` | The event waits until the turn ends. |
| `requires_action` | The event gets a 400 error. |

A client should therefore tell these two states apart. At `running`, a delay is normal. At `requires_action`, hold the event back.